An engineer at an events agency is debugging a Zoom App. The dashboard that organizers open in the main Zoom client sends updates, yet nothing shows up in the panel that runs during the meeting. Reading the code, he finds that only the dashboard side opens a connection.

That omission breaks a requirement stated in the zoom-apps-sdk skill of the Zoom plugin, part of Anthropic's knowledge-work-plugins repository. A Zoom App can run a main client instance (`inMainClient`) and a meeting instance (`inMeeting`), and for them to exchange messages, both instances must call `connect()` independently. A call from one side does not cover the other.

The fix is to run this line in each instance, after a `zoomSdk.config()` call whose capabilities include `'connect'`:

```javascript
await zoomSdk.connect();
```

The plugin's pre-meeting settings example does this, with one call in the `inMainClient` branch and another in the `inMeeting` branch.